# Style Guide Entry: Shared Request Templates and Extra Headers in Java

**Applies to:** services that call the Claude API through the Anthropic Java SDK and keep a reusable `MessageCreateParams` template.

**Convention 1: build the template once and derive from it.** SDK request and response objects have no setters. `toBuilder()` turns an instance back into a builder, and `build()` yields a modified copy. The template is unaffected, because a built object keeps its values whatever later happens to a builder.

**Convention 2: add undocumented headers and query parameters on the derived builder.** `putAdditionalHeader()` and `putAdditionalQueryParam()` belong to the builder of a params class:

```java
MessageCreateParams template = MessageCreateParams.builder()
    .maxTokens(1024L)
    .addUserMessage("Hello, Claude")
    .model(Model.CLAUDE_OPUS_5_6)
    .build();

MessageCreateParams variant = template.toBuilder()
    .maxTokens(2048L)
    .putAdditionalHeader("Secret-Header", "42")
    .putAdditionalQueryParam("secret_query_param", "42")
    .build();

Message message = client.messages().create(variant);
```

The last line follows the SDK's usual pattern: a `Params` instance goes to its corresponding client method, and the response returns deserialized into a Java class, which is `Message` for this method. `template` still holds `maxTokens` of 1024.

**Convention 3: verify extras through the accessors.** `variant._additionalHeaders()` and `variant._additionalQueryParams()` expose what was added.

**Convention 4: set each name in one place.** When a name already present on the builder is passed to a `putAdditional` method, the SDK can send both values, so the later call must not be treated as an overwrite.

**Convention 5: trusted input data only.** A `putAdditional` value can replace something the client sets, such as a header. For security reasons, these methods are never given untrusted names or values.